When Claude Tag runs a task in a Slack channel using someone's personal connectors, an organization may want that person to see each result before it posts. An admin can make this mandatory if the organization is on the Enterprise plan. The reviewer is the user whose personal connectors did the work, and the requirement is that user's review of every result.